**Trading a Premium seat between two Claude Team members without a purchase**

With every Premium seat on a Claude Team plan taken, moving a Standard user straight to Premium triggers a prompt to buy another seat. To avoid that cost, free a Premium seat first, give it to the Standard user by selecting "Premium," and finally put the former Premium user on "Standard." The freeing step is done by changing the Premium user's tier to "No seat assigned," which keeps them in the organization but without use of Claude until they have a seat again.